**We have no analytics platform connected. So I shouldn't even see the extra analytics options in /pre-meeting, right?**

Right. The /pre-meeting skill in Claude for Financial Advisors tells Claude to offer only what the run can actually deliver. Its closing message can list four further reads: thematic and factor exposure, concentration and flagged issues, a peer or model comparison, and a wealth projection. With no analytics platform, those reads are left off the menu entirely instead of being offered and then withdrawn. The same is true when a platform is connected but no portfolio was saved to it.